ChargebackDesk is a plugin in the Claude marketplace, found at claude.com/marketplace/plugins/chargebackdesk. Its subject is Stripe chargebacks and disputes, and its stated job is to help a user answer them before the deadline passes. The marketplace listing opens with the words "Respond to Stripe chargebacks and disputes before the deadline". Stripe is the only payment service that the listing names.